What stops a launch differs by company, so Anthropic's product-legal plugin sorts issues learned from past launch reviews into three tables. The template's examples show how: children's data goes under "Usually blocks" with a reason and resolution path, new data collection under "Usually requires work but ships" with the work required and typical timeline, and a new vendor already on the approved list under "Usually FYI" with why it's fine and a caveat. Together these tables define P0 versus FYI for that company and form the practice profile's Risk calibration section.